A logistics firm's developers write code all day inside a third-party coding assistant that runs on Claude. The assistant's vendor has emailed the platform lead, asking the firm to apply to Anthropic and including a link, and the lead wonders whether this is the right door. It is. A company that uses Claude inside a software vendor's product, such as a coding assistant or a customer support tool, can apply from the vendor's link for zero data retention or Enterprise Frontier Safeguards (EFS, an Anthropic program in beta). The application concerns the requests that the company sends through that vendor's product. This route is meant for companies whose vendor asked them to apply. Had no vendor asked, the firm would use the standard Enterprise Frontier Safeguards application instead.